Felix, a release manager, notices that the coding tool reports far more proposed changes than his team actually shipped last month, and he wonders which figure is right.

Both can be right, because they count different things. Claude Code's OpenTelemetry (OTel) metrics let an organization track or derive code suggestion accept rate, lines of code modified, commits created, pull requests (PRs) created, cost per unit of output, and PRs per user. Claude Code's PR metric counts the PRs that Claude Code creates, not what eventually merges. Source control and ticketing systems remain the record of what shipped. Anthropic therefore advises correlating Claude Code telemetry with GitHub or GitLab and with the ticket tracker, which is how Felix gets the full picture for his release report.